A property manager has three chores on her Monday list: put up a questionnaire for new tenants, see which rental applications are still waiting, and find a lease that someone signed last week. She wonders whether one tool inside Claude is meant for jobs like these.

The Cognito Forms listing in the Claude marketplace names closely matching examples. It gives three uses of the plugin: setting up a new intake form, checking on pending applications, and retrieving a signed document. In these cases, the listing says, "your form data is right there when you need it."

Each example corresponds to something the listing says the plugin does. A form can be built from a description, submissions can be queried, and files and documents can be pulled, all without leaving Claude.